**Archiving an MCP tunnel can't be undone**

Once an MCP tunnel in Claude Enterprise is removed, it is archived for good, and running setup against it fails with a 400 whose only fix is a new tunnel. Involve whoever operates the tunnel's stack before removing it, and pick a tunnel that is unused. Removal is one of two responses to the cap of 10 tunnels per organization, and the other is asking your Anthropic account team. The cap surfaces in claude.ai as **Limit of 10 tunnels reached** or **This organization already has the maximum number of tunnels it may create**.